An internal-tools lead, Kwame, keeps a hand-edited spreadsheet of the Claude plugins his company has built, changed and retired. It is usually weeks out of date.

He can build the history from the Compliance API activity feed instead. Four activity types cover a plugin's lifecycle: `claude_plugin_created`, `claude_plugin_updated`, `claude_plugin_replaced` and `claude_plugin_deleted`. The `activity_types[]` query parameter takes an array, so one request selects all four:

```
GET /v1/compliance/activities?activity_types[]=claude_plugin_created&activity_types[]=claude_plugin_updated&activity_types[]=claude_plugin_replaced&activity_types[]=claude_plugin_deleted
```

Each of these activities has `plugin_id` and `plugin_name` fields. Both are optional and nullable, so Kwame's import has to tolerate a record where either one is missing or null. The `activity_types[]` filter cannot be combined with `exclude_activity_types[]`.